The Claude in Chrome allowlist, the list of sites Claude is permitted to access through the browser extension, is best kept more restrictive at first. That starting point is recommended for the security of the organization's data. Team and Enterprise owners can then expand access over time, as they become comfortable with how the extension behaves.